Rafael's operations agent gains tools as a conversation goes on. After he connects a second MCP server, which supplies more tools, calls start failing with HTTP 400.

The Claude API's Messages API (`POST /v1/messages`) has three values of `error.details.error_code` for tools in a conversation:

- `tool_name_conflict`: a tool made available in `messages` takes a name that an available tool of another kind, or of another MCP server, already holds.
- `tool_reference_unresolved`: a tool change or MCP tool listing references a tool or MCP server that is not defined at that position in the conversation.
- `available_tools_limit_exceeded`: the tools available after a message exceed a limit on their number or their size.

Depending on the code, Rafael looks for a duplicate name across his servers, checks where each definition appears, or examines how many tools he offers and how large they are.